Validating security rules and configuring a project are two parts of running a Google Firebase backend, alongside work with databases, functions and hosting. Tools for both are available in Claude Code through a Google Firebase MCP integration in the Claude plugin marketplace, which is named the Firebase plugin.